Gains from a Claude API message thread show up in one place: time to first token (TTFT), the wait before the first output as the client sees it, on calls after a conversation's first. Those calls send only new messages. Nothing improves for a task made of one call, for a wait measured on a task's opening call, or for code that rebuilds its history. With short prompts, the measurement usually comes back as "can't tell".